The `user.interrupt` event type in Claude Managed Agents interrupts an agent during a run, so the moment to send it is while the agent is still running. Its sibling `user.message` has a different purpose: it carries a user message into the session. Both are values for an event object's `type`, and an application submits either one with `POST /v1/sessions/{id}/events`, or with `client.beta.sessions.events.send` in the Python SDK.